Restaurants using a menu-and-recipe-book tool sometimes receive an email saying "your cookbook is ready" for a book that ends at the soups. The backend marks a job finished whenever there is nothing left to continue with.

A missing token doesn't mean a finished turn. With Resumable Messages (beta, header `resumption-2026-10-08`; on the Claude API, Claude Opus 4.8 and Claude 5 and later models), a response without an `available` resumption token only ends the resuming. The backend then has to read `stop_reason`:

* A value such as `end_turn` means that the turn is over.
* `tool_use`, `refusal`, `model_context_window_exceeded`, `max_tokens`, `server_timeout` and `pause_turn` each call for the handling defined for that stop reason.

The tool calls of a refused response must not be run, and a response with the rare `schema_enforcement_failed` is discarded.